Which call comes first? A developer at a ski resort is scripting the launch of an overnight operations agent that should split snow reports, lift maintenance notes and staffing gaps among helpers. His draft opens the session at the top of the script and sets up the helpers further down.

For a multiagent session in Claude Managed Agents, the order is agent first and session second, because the delegation setup lives on the agent:

1. Update the coordinator, the lead agent that delegates, with its `multiagent` configuration, a top-level agent field.
2. Create the session with `sessions.create()`, referencing that coordinator. The roster of helpers is not passed here.

The feature is in beta. The SDK sets the `managed-agents-2026-04-01` header automatically on `client.beta.agents.*` and `client.beta.sessions.*` calls, and multiagent use requires no additional header. His client still creates one session and reads one stream.